`RotateClientSecret` is the Zoom Marketplace API operation that rotates an app's client secret. The Zoom plugin's endpoint inventory, `marketplace-apps.md` in Anthropic's knowledge-work-plugins repository, lists it under the App tag as a POST request. The `{appId}` segment names the app whose secret is rotated, and the base URL for the API is `https://api.zoom.us/v2`.

```
POST /marketplace/apps/{appId}/rotate_client_secret
```